The reminder-plus-recap combination joins two techniques for Claude Fable 5.2: the harness reminder sent after several silent tool-calling steps, and system prompt text asking for an opening line, brief updates, and a closing recap. Together they increase interactive updates, though runs of several tool calls between updates should still be expected. Anthropic recommends the model for work where nobody needs frequent updates, as it works well on long-running asynchronous tasks.